Switching to another Google Cloud project, moving to a different region, replacing credentials or updating pinned models can all be done after the first sign-in to Google Cloud's Agent Platform (formerly Vertex AI) in Claude Code. Each of these changes goes through the same wizard used at login, and the existing pins serve as the starting point for its model pin step. The command that brings the wizard back, available whenever the user is signed in, is `/setup-vertex`.